**Comparing an edited skill with its earlier version**

When the goal is to improve an Agent Skill that already exists, the eval baseline is the old version rather than a run with no skill. The old version has to be preserved before any edits are made, by copying the skill into the workspace directory where eval results are kept:

```
cp -r <skill-path> <workspace>/skill-snapshot/
```

Baseline runs then use that copy as their skill path, and their files are written to `old_skill/outputs/` instead of `without_skill/`.